**Q: New here, sorry if this is basic. Which kinds of IDs can trigger `No project document found with the provided id.`?**

It relates to text project documents, whose IDs look like `claude_proj_doc_...`. The Claude Compliance API's document content and metadata endpoints return this 404, with type `not_found_error`, when the document ID does not exist or the document has been deleted.

Project files are a separate kind of attachment, and this error does not apply to them. If you're holding a `claude_proj_file_...` ID, the missing-resource message to expect is `No file is found with the provided id.`

For a document ID, list the project's current attachments with `GET /v1/compliance/apps/projects/{project_id}/attachments`. A document absent from that list was deleted.